Porting its TV apps from its iOS apps is one job for which Spotify has used an automated route that runs straight from Figma designs to implemented user interfaces. Spotify's Niklas Gustavsson offered it as an example on Office Hours with Boris Cherny, in answer to whether the company's agent only builds code or also opens a simulator and starts the app. He said it can do those types of tests, and that the design-to-UI automation comes from integrating the iOS simulator with Claude.